A team that depends on a beta or research preview feature faces two risks when it adopts its own key on Claude Enterprise: the key might not cover the feature, and the feature can break. Other features turn off or behave differently, and the published list of them doesn't name every case. Going through that list together belongs before setup of customer-managed encryption keys (CMEK).